**From a discovery URL to the value Claude Desktop expects**

An identity provider's OpenID Connect discovery address ends in `/.well-known/openid-configuration`, but Claude Desktop wants the address without that suffix when it is configured for bootstrap server sign-in. A bootstrap server is the organization's HTTPS endpoint for per-user configuration. After removing the suffix, compare the result with the issuer listed in the discovery document, and add a final slash when that listed value has one. The finished HTTPS address is the `issuer` attribute of the `bootstrapOidc` object, available from version 1.10628.0.